Where do the instructions go? That question stalls a developer at a craft brewery who is building, in Java, an AI assistant for batch logs and fermentation notes. He has picked a model, drafted a paragraph of instructions and listed the tools it needs, and he has been keeping all three in a properties file of his own.

Claude Managed Agents stores these settings on the agent object. Model, system prompt and tools are all set when the agent is created through the Java SDK's beta namespace:

```java
var agent = client.beta().agents().create(AgentCreateParams.builder()
    .name("Batch Log Assistant")
    .model(BetaManagedAgentsModel.of("claude-opus-5-6"))
    .system("You summarize fermentation notes.")
    .addTool(BetaManagedAgentsAgentToolset20260401Params.builder()
        .addConfig(BetaManagedAgentsWebFetchToolConfigParams.builder().enabled(false).build())
        .addConfig(BetaManagedAgentsWebSearchToolConfigParams.builder().enabled(false).build())
        .build())
    .build());
```

Both web tools are off because this job doesn't need the web. Sessions then reference the agent by ID. A single session can depart from these settings with the `agent_with_overrides` form of `agent`, which affects that session only.